After two weeks of leave, a mobile app engineer opens a fresh session with her AI assistant. She barely remembers where the payment screen rewrite stood, and she would rather not retell the whole story from memory.

If the work was tracked in Saga — Project Tracker for AI Agents, a plugin from the Claude marketplace, a single tool call is enough to recover it. The tool is:

```
tracker_dashboard
```

One call to `tracker_dashboard` returns a full overview of the project along with a natural language summary. The plugin's listing says this call "gives full project context to resume work." It can do so because Saga keeps projects, epics, tasks, subtasks, notes and decisions in a SQLite database that lasts across sessions. The engineer asks her assistant to call the dashboard tool first, reads the summary, and continues from there.